A technical blogger is writing a link checker for his static site and has begun drafting a `run_shell` tool with his own name, description and schema so that Claude can inspect files.

He can skip that drafting, because the Claude API has an Anthropic-defined bash tool. Anthropic's orchestration mode example declares it in Python with just a type and a name, then passes it in the request's `tools` list:

```python
BASH_TOOL = {"type": "bash_20250124", "name": "bash"}
```

The declaration doesn't execute anything. The application's own code runs each requested command locally and returns the output. In the example that handler has no sandbox, so commands carry the permissions of the process that launched the script. On the blogger's laptop, a command from the model could do whatever his link checker process itself is allowed to do.